**My Claude API response has `anthropic-priority-*` headers, so it must have been served on Priority Tier, right?**

Not necessarily. The presence of headers such as `anthropic-priority-input-tokens-remaining` shows that the request was eligible for Priority Tier, even if it was over the Priority Tier limit. They come back for `service_tier="auto"` requests to a model with a Priority Tier commitment. A request beyond the committed capacity falls back to standard tier.

Use the headers to detect eligibility, and use the `service_tier` field in the response's `usage` object to learn which tier was assigned. A value of `"priority"` there confirms Priority Tier.

Priority Tier is legacy and limited to organizations with an existing commitment.